Owen is the IT administrator at an engineering firm. He has been emailing developers a list of Claude Code settings and asking them to paste it into their own files, which anyone can later edit.

Managed settings fit this need, because settings that an organization decides can't be changed from a developer's own files. They most commonly arrive in one of three ways:

- Server-managed settings, which Claude Code fetches from the claude.ai admin console or from a self-hosted Claude apps gateway.
- MDM or OS-level policies, and `managed-settings.json` files in a system directory.
- An embedding host such as Claude Desktop, which passes them through the SDK `managedSettings` option.

A developer can run `/status` in Claude Code and read the `Setting sources` line to see which managed source applies to them.